Compliance API results for local sessions, the Claude Enterprise sessions that run on users' machines, lag slightly behind live activity. Newly started sessions and newly sent messages become visible after a short processing delay, typically within minutes. An empty result from `GET /v1/compliance/apps/sessions/local` right after a session begins is therefore not proof that the session went uncaptured.